# Troubleshooting: Ruby code that misbehaves after a December 2026 SDK upgrade

Several December 2026 releases of the Anthropic Ruby SDK changed the shape or spelling of values. Match your symptom to one of these entries.

**A check on a plugin's content scan never fires, and nothing raises.** In 2.21.0 (2026-12-14), `content_scan.reason` became an enum and its values went from kebab-case to snake_case. `credential-exposure` became `credential_exposure`. Comparisons with the old strings stop matching with no error, so search for them and respell them.

**Telemetry health fields are missing.** Version 2.22.0 (2026-12-16) removed deprecated fields from beta telemetry destinations as the resource arrived outside beta. Read `last_error`, `last_error_at` and `last_success_at` under `delivery_health.traces`, not directly under `delivery_health`. After a delete, the response carries `telemetry_destination_id` instead of `id`. The beta resource also stopped sending a beta value by default and took on the generally available API's fields.

**Code that reads MCP tool output as text breaks.** Version 2.23.0 (2026-12-18) added images in Model Context Protocol (MCP) tool results, with `mcp-client-2026-11-21` replacing earlier MCP beta headers. Items of `mcp_tool_result` content in the beta types became text or image blocks. Check each item's type.

**Reading refusal fields fails.** The beta `stop_details` became a union of types in 2.25.0 (2026-12-22) and gained `schema_enforcement_failed`. Test the type first.

**A stream ends a block with an unfamiliar type.** As of 2.25.0, streaming handles incomplete blocks and replayed output. A block that was cut off arrives in `ContentBlockStopEvent#content_block` as an `incomplete_*` block, which the RBI and RBS type signatures include.